An upgrade of an older Python project that calls the Claude API raises two questions. First, is the interpreter recent enough? The Anthropic Python SDK needs Python 3.10 or later. Second, is the project still on a 0.x release of `anthropic`? If so, the step to v1 includes breaking changes. To find out what they are, read `MIGRATION.md` in the GitHub repository `anthropics/anthropic-sdk-python`, which is the v1 migration guide.